**When I query a date range for user activity, every number is simply the daily values added up, correct?**

Only partly. In rollup mode, which `starting_date` enables on the Claude API's beta List User Activity endpoint (`GET /v1/organizations/analytics/users`, Claude Enterprise, `read:analytics` key), addable counters are summed across days. A distinct count is treated differently: it is never summed where summing could count the same thing twice.

Depending on the field, its value for the range is one of four things. It may be recomputed exactly over the window, it may be approximate with typical error under 2%, or it may be null. For creation-event counts, whose daily values cannot overlap, it is a per-day sum that is itself exact. Each field's own description says which treatment applies to it.